An architecture firm has rolled out Claude Enterprise to its designers. A developer on the internal tools team suggests turning on encryption with the firm's own AWS key for a week, watching what happens, and rolling back if people complain.

On Claude Enterprise there is no rollback. Adding a customer-managed encryption key (CMEK) can't be undone, and the key can't be removed from the organization or replaced. CMEK applies to the whole organization, and adding the key turns off or changes some features for every user, so a trial with a handful of designers in the same organization isn't possible.

To try CMEK first, use a separate organization. Before adding an AWS KMS key to the firm's main organization, the Owner or Primary Owner should know which features turn off or change, and afterward tell users about those changes.